**Q: I assumed that a message from my MCP App goes straight to Claude and runs like a prompt the user typed. Why does Claude stop and wait when I test it?**

That pause is the agreement step. Claude acts on a message from an MCP App only when the user agrees to it. If the user hasn't already agreed to your app's messages, Claude does one of two things once it accepts the message: it asks the user to allow the message, or it places the text in the user's message box, ready to send. The user agrees by allowing the message in the first case and by sending the text themselves in the second. Calling `app.sendMessage` from your app's UI therefore doesn't on its own make Claude carry out the request.